The `decision` field of a Control block in Anthropic's Compliance API remote session messages holds `allow`, `deny` or null, and its meaning depends on `subtype`. On `permission_response`, the answer to a tool permission request, it is `allow` or `deny`, or null if the server cannot tell what the answer decided. On `remote_tool_call`, a request sent to the user's computer, `allow` means it was sent as allowed, `deny` means the session reported the call declined, and anything else is null. Every other event has null. An `allow` does not prove that the call ran.